# Design note: an access review job for Claude Enterprise

**Goal.** A scheduled job reviews groups and unaccepted invites in our Claude Enterprise organization.

**API surface.** The job calls the Admin API under `https://api.anthropic.com/v1/organizations/`. The invite endpoints are shared with Claude Console organizations. The group endpoints sit in that same API but exist for Claude Enterprise alone, so the group stage could not be reused for a Console organization.

**Group stage.** The job lists groups and stores `id`, `name`, and `role_ids`. Where a group carries sensitive roles, it pages through `GET /v1/organizations/rbac_groups/{rbac_group_id}/members` and checks each email against the identity provider's roster. These reads need `read:rbac_groups`. We would add `write:rbac_groups` only if the job starts making changes, since that scope permits creating, renaming, and deleting groups as well as adding and removing members.

**Invite stage.** Our plan has a finite seat pool, so every `pending` (unaccepted) invite occupies a seat until it is withdrawn or expires. The job reports those invites. On a plan without a seat pool, invites consume nothing and this report would recover no seats.

**Key ownership.** The job's key was created in claude.ai, so it does not expire. It belongs to the organization and stays active with its original scopes if its creator is removed, deprovisioned, or downgraded. Since the secret works for anyone with a copy, offboarding the creator triggers a rotation: create a replacement, move the job to it, then delete the old key at https://admin.claude.com/api-keys or in the **Keys** section of https://claude.ai/admin-settings/api-access.